**Can header casing really matter when upgrading the Anthropic Python SDK?**

*A reviewer on my 1.x pull request asked whether any header appears twice with different capitalization. That sounded like nitpicking.*

The reviewer is asking about one of two header checks in an `anthropic` Python SDK upgrade from 0.x to 1.x. Custom headers are checked for:

1. the same header present in different casings, such as `X-Team` and `x-team`
2. values of type `bytes`, such as `b"..."`

Custom headers can be supplied through `default_headers`, `extra_headers` or `ANTHROPIC_CUSTOM_HEADERS`, so search for all three names and inspect each header map that you find for both problems. Include tests, docs snippets and notebooks that fall inside the scope of the upgrade.